**Claude Science desktop app sign-in stops at claude.ai**

Sign-in to the Claude Science desktop app passes through claude.ai, and it can stop there for four reasons. Access to the app may have ended for your plan; standalone access ended on December 16, 2026 (January 8, 2027 for Enterprise). Your account may be one that can't use the desktop app. The redirect may have been unable to return, in which case **Paste code instead** is available in a browser tab or in the Windows app. Or your Team or Enterprise organization hasn't enabled Claude Science yet.